The `zoom-meeting-sdk-windows` skill, part of the partner-built Zoom plugin in Anthropic's `knowledge-work-plugins` repository, tells Claude not to use CMake when creating a new project for the Zoom Meeting SDK for Windows. Its instruction is to always create a native Visual Studio project, made of a `.sln` solution file and a `.vcxproj` project file. The skill counts this among its "hard-won preferences from real project experience".